**How do I get access to Claude Mythos 5.2, and will it cost more than Fable?**

Access is restricted to organizations that have been verified through one of Anthropic's verification programs, such as the Cyber Verification Program. There are two ways to request it: apply to the program that covers your use case, or contact your account team.

It won't cost more. Claude Mythos 5.2 shares its pricing with Claude Fable 5.2, which charges $8 per million input tokens and $40 per million output tokens. The two also have the same capabilities and specifications, including a 1M-token context window and 128K tokens of maximum output. The verification requirement applies to Mythos 5.2.